The `k12-lesson-differentiation` skill, kept in the GitHub repository anthropics/k12-teacher-skills, has an ELA (English language arts) reference file that fixes the order of the teacher plan, the document with `id: teacher_plan`. A header comes first, with the verbatim standard, grade, strand (RL/RI/W/SL/L), duration, curriculum and learner needs. The headings that follow are Learning Objective, Differentiation Overview, Tier Design, Formative Check, Anchor Activity, Flexible Grouping, Why this works (1), Why this works (2) and Next Steps. Each "Why this works" entry gives one specific tier design choice and the reasoning behind it.